After some trial and error, Claude got an unlisted export to finish for a CFO, who would like next quarter's run to skip the detective work.

The tres-report-create skill in the TRES Finance plugin for Claude Code tells Claude to persist what it learned once a new report triggers cleanly to `DONE`, in two ways. For the short term, Claude saves the recipe with the MCP `memory` tool: the trigger query, the `exportFormat`, the working variable types and any required filters.

For a durable record, Claude proposes a new row for the skill's own tables, giving the report name, `exportFormat`, trigger query and required params. It surfaces that proposal to the user, here the CFO, so that the skill stays current.